An event planner named Grace notices that her ledger shows payments to "John Smith" while PayPal shows payments to "John A. Smith." She isn't sure whether that is one sound technician or two people, and the answer changes the totals for year-end contractor forms.

In year-end 1099 prep, the tax-season-organizer skill from Anthropic's small-business plugin tells Claude to combine payments across all sources and sum them by individual or business entity. It deduplicates by name but does not merge payees automatically. A pair like "John Smith" and "John A. Smith" is flagged as a likely duplicate for human review.

So Grace's prep package shows the two names as a possible match for a person to check, and Claude leaves them unmerged.